# Decision guide: which limit did my Claude API request exceed?

A Claude API request can be "too big" in several senses, and they do not share one status code. Use the status, error type and message to pick the fix.

| What was exceeded | Response |
| --- | --- |
| Maximum request body size, or image data too large | 413 `request_too_large` |
| The model's context window | 400 `invalid_request_error`, `prompt is too long` |
| The model's limit for `max_tokens` | 400 validation error |
| `budget_tokens` equal to or above `max_tokens` | 400 validation error |

**If you see a 413,** the body is over the maximum size or the image data is too large. Send less: truncate the conversation history, compress or resize the images, or split a large document into chunks.

**If you see a 400 saying `prompt is too long`,** the input does not fit the model's context window. This is a separate error from the 413, so code that watches only for `request_too_large` will not catch it.

**If a 400 follows a high `max_tokens` value,** compare that value with the limit of the model you chose. Going over the limit fails validation, and the fix is a lower number.

**If you use extended thinking with `budget_tokens`,** the thinking budget parameter, keep it strictly below `max_tokens`. Equal values are rejected, just as a larger budget is. This rule matters only where the model accepts the parameter: Claude Opus 5.6, for example, returns a 400 for `thinking: {type: "enabled", budget_tokens: N}` whatever the number, and takes `thinking: {type: "adaptive"}` instead.